**Q: Checking before I write a parser: Zoom WebSocket events all share one envelope, and the timestamp is in milliseconds. Correct?**

Correct on both points, according to the WebSockets event reference in the partner-built Zoom plugin for Claude. It says all WebSocket events follow this structure:

```json
{
  "event": "event.type",
  "event_ts": 1706123456789,
  "payload": {
    "account_id": "abcD3ojkdbjfg",
    "object": {
      // Event-specific data
    }
  }
}
```

The top-level `event` is a string that identifies the event type. The number in `event_ts` is a Unix timestamp in milliseconds. Inside `payload`, the string `account_id` is the Zoom account ID, and `object` carries the event-specific payload. A parser can read `event` first and then interpret `payload.object` for that type.